**`latency_s` from recording to comparison**

`latency_s` is the per-row timing field used when an eval hill-climb on a Claude-powered app targets latency. Each row records that task's value on the wait chosen for the work. For time to finish, the value is the whole task's seconds. For a first-token metric, it is the first call's value. To compare configurations, compute the chosen percentile yourself from `results.jsonl`. The latency column in the report is a mean and does not show that percentile.